For a quick preflight and debugging pass on a Flutter app that uses the Zoom Video SDK, the partner-built Zoom plugin for Claude supplies a 5-minute checklist. For package setup and platform prerequisites, it supplies a setup guide at `examples/setup-guide.md`. The checklist is the file RUNBOOK.md, and both documents come with the zoom-video-sdk-flutter skill in the GitHub repository anthropics/knowledge-work-plugins.